**Passing an API key as a Bearer token to look up its organization**

With a Claude API key stored in `$ANTHROPIC_API_KEY`, one shell command retrieves information about the organization associated with it. The key goes after the word `Bearer` in the `Authorization` header, and an `anthropic-version` header set to `2026-10-21` accompanies it:

```bash
curl https://api.anthropic.com/v1/organizations/me -H 'anthropic-version: 2026-10-21' -H "Authorization: Bearer $ANTHROPIC_API_KEY"
```

This curl request reaches the Claude API's Get Current Organization endpoint, `GET /v1/organizations/me`.